**Design note: data settings and chat records for Claude Duet for Mac**

*Purpose.* This note sets out how an organization's data settings and monitoring tools relate to Claude Duet for Mac, which runs on Team plans and on Enterprise plans in the private beta.

*The features in question.* With computer use, a beta feature that is off by default, Claude sees, clicks, and types in apps a member allows, and it saves screenshots with the conversation. With folders, Claude searches and reads files in folders the member adds. Those files are processed on Anthropic's servers, and what Claude finds stays with the conversation even if the folder is removed.

*Organizations that can't use them.* Computer use and folders are both unavailable when an organization has any one of the following:

- the HIPAA-ready configuration
- zero data retention (ZDR) for Claude Code
- customer-managed encryption keys (CMEK)
- a custom data retention period
- FERPA or K-12 settings

A rollout plan should compare the organization's settings with this list before promising either feature to members.

*Records.* The Compliance API doesn't include Claude Duet chats yet. The gap covers the screenshots and the text from files inside those chats. Cowork monitoring is not a substitute, and admins shouldn't depend on it for a record of what happened in Claude Duet.

*Switches that don't reach Claude Duet.* An admin who turns off Cowork for the organization leaves Claude Duet unaffected, and the same holds for turning off auto mode. The Mac app follows the organization's Claude Duet setting, while apps and folders follow the Computer use setting at Organization settings > Capabilities > Claude Desktop > Computer use.